Three colleagues at a property management firm each wrote their own instructions for condensing lease agreements, and they keep arguing about whose works best. A side-by-side test gives them numbers to compare, and the Claude Cookbook guide "Summarization with Claude" (August 7, 2024) offers a model for one. It uses Promptfoo, an open source LLM evaluation toolkit, to compare three summarization prompts defined in `prompts.py`:

```python
prompts = ["basic_summarize", "guided_legal_summary", "summarize_long_document"]
```

The Python analysis then reports results for every combination of prompt and model; the recorded run used the older Claude 3.5 Sonnet and Claude 3 Haiku. The guide suggests this kind of tooling because a Jupyter Notebook is a good start for prompt engineering, but larger datasets and more numerous prompts call for tools that scale.